To keep a TypeScript process continuously executing tool calls for Claude Managed Agents on your own infrastructure, read the environment key from `ANTHROPIC_ENVIRONMENT_KEY` and the self-hosted environment's ID from `ANTHROPIC_ENVIRONMENT_ID`. Build the Anthropic client from that key, then give both values, a working directory and an abort signal to the SDK's beta helper for this job, `EnvironmentWorker`.

```typescript
import Anthropic from "@anthropic-ai/sdk";
import { EnvironmentWorker } from "@anthropic-ai/sdk/helpers/beta/environments";

const ctrl = new AbortController();
const environmentId = process.env.ANTHROPIC_ENVIRONMENT_ID!;
const environmentKey = process.env.ANTHROPIC_ENVIRONMENT_KEY!;
const client = new Anthropic({ authToken: environmentKey });

await new EnvironmentWorker({ client, environmentId, environmentKey, workdir: "/workspace", signal: ctrl.signal }).run();
```